After a legal-publishing startup switched its citation-checking agent from an older Claude model to Claude Opus 5, the run logs looked different. The prompt and tools were unchanged, yet the agent now handed pieces of each job to helper agents more often. The developer suspected a bug in the tool setup.

The shift is expected. Claude Opus 5 delegates to subagents (specialized helpers that a main agent passes work to) more readily than prior models. If the extra delegation suits the work, nothing has to change. If it looks excessive, the developer should state in the prompt when subagents are and aren't warranted: for example, that they fit parallel or independent work, while simple tasks and sequential operations should be done directly. Anthropic also publishes guidance on controlling subagent spawning, with a sample prompt for damping the behavior.